To make Claude reachable from the Lock Screen of a device running iOS 18 or above, begin with a tap and hold on the Lock Screen itself, which brings up Customize Wallpaper. From there, tap "Customize" and pick "Lock Screen." Two circular slots sit at the bottom, and clicking an empty area on either one lets you scroll to the item to add, "Open Claude." Finish with "Done," found in the top right corner. The result is a Lock Screen shortcut to the Claude for iOS app.